`client.beta.deployment_runs.*` and its sibling `client.beta.deployments.*` are the SDK call groups for scheduled deployments in Claude Managed Agents. A scheduled deployment runs an agent on a recurring cron schedule. The feature is in beta and is gated by the `managed-agents-2026-04-01` header, which the SDK adds on its own to calls in both groups. Code that uses these methods never sets the header. A curl request gets no such help and has to carry this line itself:

```bash
-H "anthropic-beta: managed-agents-2026-04-01"
```